**Measuring every prompt change to a slide-generating agent**

So that each prompt change is "measured, not vibed", one Anthropic Code with Claude workshop scores a PPTX-generating Managed Agent on a suite of 10 tasks. The grader has two layers: programmatic metrics on the `.pptx` XML, and an LLM judging the rendered slides. Six variants are scored in sequence, from naive through visual, typography, palette and density to QA-loop. This is "Eval-Driven Agent Development", located in `eval-driven-agent-development/` of `anthropics/cwc-workshops`.